Usage analytics is an option for organizations that manage Claude Desktop on 3P (third-party mode) from the Enterprise Admin Console, which Anthropic hosts under Organization settings on claude.ai. Once an organization turns it on, its users' apps report three kinds of counts to Anthropic: sessions, tokens, and estimated cost. No prompt content, response content, or file content appears in those reports.